An ecologist has three reservations about using AI. He would like help with an analysis but prefers to keep his dataset to himself. He has received confident answers with no way to see how they were reached. And he is curious about delegating a multi-step job, though he cannot tell whether the output would be sound.

The learning goals of AI Fluency for Scientists, a beta course on Claude Academy, match these concerns one for one. By the end of the course, a learner can get help analyzing sensitive data without sharing the data. A learner can also ask for answers that can be checked, with the code, assumptions and sources shown. The third skill is handing off a whole workflow and then testing whether the result can be trusted.